404 Not Found, with error type `not_found_error`, is what the Claude API returns in four situations: the model ID contains a typo, the model ID has been retired, the model ID exists but is not available to the caller's organization, or the API endpoint is invalid. Three of the four causes involve the model ID and one involves the endpoint. A 404 is not retryable.